**The `_meta` field of an MCP Server Card**

`_meta` is the optional, namespaced field in an MCP Server Card, the static document that describes a remote Model Context Protocol (MCP) server. SEP-2127 (Final, Extensions Track, created 2026-01-21) assigns it to non-standard metadata. It has a clear limit: `_meta` is not used to advertise MCP capabilities or negotiated extension support, and it does not stand in for standardized capability or extension fields, which the initial card format does not include.